**Recognizing a value like `rbac_role_01SGBg3kEnZrdsVR2QmyJbvD`**

A string such as `rbac_role_01SGBg3kEnZrdsVR2QmyJbvD` in a Claude Compliance API role listing identifies a role. This kind of identifier is called a tagged ID, and the example shown begins with `rbac_role_`. In the response of List Compliance Roles, which is requested with `GET /v1/compliance/organizations/{org_uuid}/roles`, the value is found in the `id` field of each object in the `data` array.